**I've run plenty of evals elsewhere. I assume MCPJam's Claude connector has tools for comparing and backtesting runs, and for stopping one. Correct?**

Yes, all three are covered. The MCPJam connector, which lets Claude test MCP servers through your MCPJam projects, includes `compare_eval_run` for comparison and `cancel_eval_run` for cancellation. Backtesting has two tools: `backtest_eval_run` and `backtest_eval_run_judge`. These four sit beside the connector's broader abilities to launch evaluation runs and to investigate failures through results and traces. One cost note applies to evaluation runs in general: they consume your organization's MCPJam credits or its configured provider keys.